A photo-captioning shop has processed a regional newspaper's picture archive in bulk. The plan for closing out reads: shut the paper's Claude Platform workspace today, collect the captions and clear the uploads next week.

Next week is too late. Archiving a workspace, which is required before an attached user profile (the end customer's record) can be deleted, doesn't delete the workspace's files or message batch results. It leaves them in place and out of reach, because afterward you can neither download nor delete them.

The order has to be reversed. While the workspace is still active, take out the batch results and files worth keeping, and delete anything you have to erase. Archive only after that, through the Admin API with admin access or the Claude Console. Archiving can't be undone and stops all requests through the workspace.